`model.get_latent_representation()` returns the joint RNA and ATAC latent representation from a trained MultiVI model. In the scvi-tools skill of Anthropic's bio-research plugin, the output is stored in `mdata.obsm["X_MultiVI"]` and used for clustering with scanpy (`sc`): `sc.pp.neighbors` runs on that representation, followed by `sc.tl.umap` and Leiden clustering at resolution 1.0.

```python
latent = model.get_latent_representation()
mdata.obsm["X_MultiVI"] = latent

sc.pp.neighbors(mdata, use_rep="X_MultiVI")
sc.tl.umap(mdata)
sc.tl.leiden(mdata, resolution=1.0)
```